Each number in a text embedding (the list of numbers an embedding model produces to represent a text's meaning) is essentially a score for some quality or feature of the input. What each specific number represents is not known. The embedding model learns these features during training, and they are neither explicitly labeled nor interpretable. When the Claude Academy course on Claude with Google Cloud's Vertex AI imagines one number as "how happy the text is" and another as "how much the text talks about oceans", those labels are conceptual examples only.